**Our shared HTTP wrapper replays any request that gets a 5xx. Should plugin creation be exempt?**

Yes, exempt it. A `5xx` from `POST /v1/organizations/plugins` in the Claude Enterprise Plugins API doesn't prove that the plugin is absent. On `503` `registration_pending`, the plugin was created but its registration did not complete. Do not resend the create. Upload the same files as a version of the plugin named in `details.plugin_id`, using `POST /v1/organizations/plugins/{plugin_id}/versions`. On any other `5xx`, the plugin might have been created, so find out whether the upload was stored before sending anything again. Your wrapper is also not the only source of repeats: the SDK can send a failed upload again by itself, so account for that in automated publishing.